`/code-modernization:modernize` is the entry command of the Code Modernization plugin for Claude Code. It asks a couple of short questions about what the user wants to do, finds the code, writes the answers once to `INTENT.md`, shows the road ahead and gives the exact first command. Every later command reads `INTENT.md`, so nothing is asked twice. Its "Understand it first" option delivers the assessment, the map, the business rules and a plan, and rebuilds no code.